**Worked Example: Scoring a Hypothetical Cell-Type Project**

The Risk Assessment and Assumption Analysis skill in Anthropic's Bio-Research plugin gives each project assumption two scores: a Risk Level and a Time to Test, the months until its validity is known. Level 1 means very likely (>90% confidence), 2 likely (70-90%), 3 uncertain (40-70%), 4 unlikely (10-40%) and 5 very unlikely (<10%).

Suppose a postdoc plans to look for new cell types. The assumptions below come from the skill's own examples, while the confidence figures and months are made up for illustration.

| Assumption | Type | Confidence | Risk Level | Months |
|---|---|---|---|---|
| Sequencing will generate high-quality data | B | 95% | 1 | 3 |
| A specific cell type can be isolated | B | 55% | 3 | 8 |
| The biological effect size is detectable | A | 75% | 2 | 12 |
| New cell types exist beyond what's currently known | A | 25% | 4 | 20 |

Type A rows concern biological reality, facts that either are or aren't true and won't change during the project. Type B rows concern technical capability, which can change as methods improve.

The table is then checked against the skill's four red flags. The last row triggers the Late High-Risk Problem, since a level 4-5 assumption won't read out until beyond 18 months. The schedule also suggests the Ostrich Pattern, starting with low-risk work while avoiding high-risk tests, because the safest item comes first and the riskiest last. The Multiple Miracles flag needs more than 2-3 assumptions at level 4-5, and this table has one. With a single high-risk item, there is also no Dependency Chain, which means high-risk assumptions stacked in sequence.